Thousands of scenarios are run through Monte Carlo simulations when a market event or a client change prompts Amazon EventBridge to start Claude's analysis, in a portfolio design that monitors 24/7. The recommendations Claude explains account for transaction costs, tax implications and client constraints kept in RDS, while Amazon S3 holds the audit trails. Anthropic's financial services guide to building autonomous AI agents describes this under risk assessment and rebalancing.